**Q: Why did the Anthropic CLI jump from 1.x to 2.0? Anything breaking?**

Yes, one item was marked as a breaking change. Anthropic CLI (`ant`) 2.0.0, released on 2026-10-21, added support for the new API version `2026-10-21`, and that support was the release's listed breaking change. It followed 1.44.0, which had come out on 2026-10-20.

Version 2.0.0 also extended list spend limits, the operation that lists spend limits, in two ways. It gained a `workspace_id` filter, and it gained the `usage_tier` scope type. If your scripts are pinned to a 1.x build, test them against 2.0.0 or later before switching.